A team's website-testing bot attaches a screenshot whenever a checkout test breaks, so that Claude can see the broken page. Every request that reports a failure with a screenshot is turned away.

On the Claude Messages API, a failed tool result can hold text only. The rule covers a `tool_result` block with `status: "failed"`, the value that async tools use for a failed result, and a block with `is_error: true`. A block of any other type in `content`, such as an image, produces a 400 error: ``all content must be type `text` if `is_error` is true``.

The team removes the image from the failed result and describes the problem in words, for example, "The checkout test failed: the Pay button never appeared." The text can't be skipped, because empty `content` on a failed result returns a separate 400 error.